**Hand trace: five live events through a Claude Managed Agents reconnect loop**

Reconnecting to an existing Claude Managed Agents session (beta) without missing events combines a fresh stream with the event history. This Python loop does so, and it borrows the `session.error` branch used in ordinary streaming.

```python
with client.beta.sessions.events.stream(session.id) as stream:
    history = client.beta.sessions.events.list(session.id)
    seen_event_ids = {past_event.id for past_event in history}

    for event in stream:
        if event.type == "event_start" or event.type == "event_delta":
            continue
        if event.id in seen_event_ids:
            continue
        seen_event_ids.add(event.id)
        match event.type:
            case "agent.message":
                for block in event.content:
                    if block.type == "text":
                        print(block.text, end="")
            case "session.status_idle":
                break
            case "session.error":
                error_message = event.error.message if event.error else "unknown"
                print(f"\n[Error: {error_message}]")
                break
```

Letters stand in for event IDs. Suppose the history returns A, B and C, where C was emitted while the open stream was buffering. The set starts as {A, B, C}.

| Live event | What the loop does |
| --- | --- |
| `agent.message`, ID C | It finds C in the set and skips it. |
| `event_start` | It continues before `event.id` is read. |
| `event_delta` | It continues the same way, as delta previews aren't enabled on this connection. |
| `agent.message`, ID D | It adds D to the set, then prints the text blocks. |
| `session.error`, ID E | It adds E, prints the error message and breaks. |

Event C shows why deduplication exists: opening the stream before listing lets one event arrive by both routes. Event E shows the session's error channel, and the output reads `[Error: unknown]` if `event.error` is empty. The trace omits one step for sessions with async tools, where calls in the history that still await an answer must be answered as well.